`CMA_review_pull_requests.ipynb`, the Claude Managed Agents cookbook for finding, proving and fixing bugs in a pull request, proves each bug through a custom tool. The developer's own code answers that tool with a clean test run. Two related resources exist: `pr_review_crew.ipynb` is the Agent SDK version, and the full app is in the `pr-review-crew` folder of the `anthropics/claude-quickstarts` repository.